**Design note: why a Kubernetes settings change is more than one Helm command**

On Kubernetes, changing a setting of self-hosted Claude Managed Agents uses `helm upgrade`. Several things can go wrong quietly, and each part of the procedure guards against one of them.

*The chart and the image travel together.* A chart deploys the server image from its own release, except when your values pin `image.tag` or `image.reference`. A newer archive can therefore turn a small settings edit into an upgrade of servers and database, with no backup taken. Work from the installed release's archive.

*Helm can forget.* Values files or `--set` values missing from the command can be dropped. From the archive's top directory, run the following, appending every one that your servers use now:

```bash
helm upgrade cma-server kubernetes/server/chart --namespace cma-server --wait
```

*Helm can reinterpret text.* A text setting that looks numeric or boolean might be changed without an error, or might stop the server from starting. Quoting it, as in `"0123"`, avoids both.

*Old servers can hide a bad change.* After the upgrade, restart and then watch the rollout:

```bash
kubectl -n cma-server rollout restart deployment -l anthropic.com/role=server
kubectl -n cma-server rollout status deployment -l anthropic.com/role=server --timeout=5m
```

When new servers fail to start, the earlier ones retain the previous settings, but that lasts only until they restart. Repair the failure at once.

*The log shows what was applied.* On startup the server prints the settings you set and most defaults, each tagged with its origin, for example `server.addr=0.0.0.0:8400 (file)`. A secret is printed as `***`.